Questions about scaling agentic AI inside an organization get answers from two sides, a customer practitioner and Anthropic's Applied AI team, in the Q&A portion of a webinar built around Sentry's experience. Newcomers to Claude Code are part of its intended audience, and so are those looking to grow their Model Context Protocol (MCP) implementation. That on-demand session, listed on claude.com, is called "Building with MCP and Claude Code: Sentry's 0 to 1 Story."